To work out which Claude app produced a transcript, a public library system's script scans the text for shell commands and spreadsheet terms. It is often wrong.

The Compliance API for Claude Enterprise states the origin. Each local session (a conversation run on a user's machine) has a `product_surface` field, a string or `null`:

* `cowork`: Cowork in Claude Desktop
* `claude_code`: Claude Code
* `claude_science`: Claude Science
* `claude_in_chrome`: the built-in chat in the Claude in Chrome extension
* `office_agents`, alone or with an app suffix: Claude for Microsoft 365 or a Google Docs, Sheets or Slides add-in
* `null`: the product was not recorded

Coverage of some products is in beta. The value comes from the session's most recent activity and can change over time, so the script should overwrite its stored copy whenever it sees the session again.